**`/compact`, restarts, and `.gitignore` as performance remedies in Claude Code**

`/compact` is the Claude Code command that reduces context size, and running it regularly is one recommended remedy for high CPU or memory usage. Two other habits go with it: close and restart Claude Code between major tasks, and consider adding large build directories to your `.gitignore` file. Claude Code is designed to work with most development environments, but processing a large codebase may consume significant resources.